**`claude mcp add` at local scope**

The `--scope local` option of `claude mcp add` adds a Model Context Protocol (MCP) server to Claude Code for the current project only, private to you. Local is the default, so these two commands have the same effect:

```bash
claude mcp add --transport http stripe https://mcp.stripe.com
claude mcp add --transport http stripe --scope local https://mcp.stripe.com
```

Run from `/path/to/your/project`, either one writes this into `~/.claude.json`:

```json
{
  "projects": {
    "/path/to/your/project": {
      "mcpServers": {
        "stripe": {
          "type": "http",
          "url": "https://mcp.stripe.com"
        }
      }
    }
  }
}
```